To go on receiving desktop notifications from the `PushNotification` tool in Claude Code even while the terminal has your focus or you are typing in it, turn off the presence check. Mobile pushes from the same tool aren't guaranteed by this, because Anthropic's servers may hold one back on detecting your activity. In Claude Code v2.1.193 and newer, the environment variable for this is `CLAUDE_CODE_DISABLE_NOTIFICATION_PRESENCE_CHECK`, with the value `1`.

```json
{
  "env": {
    "CLAUDE_CODE_DISABLE_NOTIFICATION_PRESENCE_CHECK": "1"
  }
}
```